A fitness coach has a half-finished mobile app and has discovered that an early technology choice no longer suits the devices she can test on. She fears that starting over means weeks of lost work. Respiro, the iOS stress management app by Kostiantyn Vlasenko, went through a similar turn.

Its initial MVP, the minimum viable first version, was based on React Native. That version became problematic because Vlasenko lacked an Android phone to test on. According to Anthropic's May 1, 2026 profile, he used Claude Code to rewrite the app in Swift, from scratch, in a few hours. Vlasenko was a project manager with no programming experience who had started Respiro for the Built With Opus 4.6 Claude Code Hackathon, and the profile describes the pivot as painless.